Claude in Chrome, like other browser AI, faces unique security risks, Anthropic warns. One is the prompt injection attack, in which instructions hidden on a page try to trick Claude into unintended actions such as sharing bank information or deleting important files. Anthropic says the extension's built-in defenses have been tested against real attacks but aren't foolproof: attack vectors are constantly evolving and Claude may hallucinate. It has shared its testing results, including possible attack scenarios.